Requests pour into an internal analytics queue at a grocery chain. Most read like "what were dairy sales last week?" A few read like "build me a full supplier scorecard workbook." The developer assumed that a stream of requests must be handled one uniform way.

Claude Managed Agents (beta) draws the line per request. One that becomes its own deliverable still gets an outcome in its session, in the same way that a PR opened per issue would. An outcome is a task plus rubric sent as `user.define_outcome`, which makes a grader score the work and the agent revise it. A reply or a short answer gets no outcome.

The router therefore sends the dairy question as a plain `user.message`, and starts the scorecard's session with `user.define_outcome` and a rubric describing the workbook.